**Which version wins when a Claude Code plugin declares two**

A Claude Code plugin's version string can be written in two places: its entry in the marketplace's `marketplace.json` and its own manifest, `plugin.json`. If both are set, the manifest's value is the one that counts, and running `claude plugin validate` produces a warning about it. A maintainer who bumps the number only in the marketplace entry therefore doesn't override the manifest. The field in question is `version` in both files.